The designer of a dairy cooperative's intranet asks for colored badges beside each colleague's name and wonders whether one person might need several. The data comes from the cooperative's Claude Enterprise (claude.ai) organization.

One badge per person is enough. Each member holds exactly one organization role, and the Admin API returns it in the `role` field of member reads such as `GET /v1/organizations/users`. There are five possible values:

- `user` is a standard member.
- `managed` is a member whose permissions come from the custom roles attached to their groups.
- `membership_admin` can manage the organization's members.
- `owner` is an organization owner.
- `primary_owner` is the organization's primary owner, and exactly one member has this role.

A `managed` badge says little about what the person can do, since that depends on the groups' custom roles. The intranet can show the `primary_owner` badge knowing it appears once.